A law lecturer preparing a seminar asks his assistant whether a certain clause would hold up. The reply cites legislation and then offers a view. He wants to know which part came from the research tool and which part is reasoning laid on top of it.

For Aptus.AI - NextOS, a plugin in the Claude marketplace that connects an assistant to the Aptus.AI legal platform, the listing divides the work in one sentence: "The connector retrieves and reports; your assistant draws the conclusions." The connector finds the legal sources and reports what each provides, with short verbatim quotations, the act's in-force status and a link to the full text. Any conclusion about his clause is the assistant's. He can check that conclusion against the quotations and the linked texts on Aptus.AI.